**Q: We're on GitHub Enterprise Cloud with Enterprise Managed Users, and our repos aren't showing up for Claude's Code Review. Do I need an enterprise admin to approve the app at the enterprise level first?**

No, there is no separate enterprise-level approval step. For Code Review for Claude Code (Team and Enterprise plans), an organization on GitHub Enterprise Cloud with Enterprise Managed Users (EMU) should authorize Claude while signed in with the managed account and with an active SSO (single sign-on) session.

Also confirm that the Claude GitHub App can reach the repositories you expect. In your GitHub organization's settings, find it under **Installed GitHub Apps** and check whether it has access to all repositories or only selected ones.